**To save money, I switch my agent to a cheaper Claude model for easy steps and then switch back. Any downside?**

There is one: on the Claude API, changing models in the middle of a session invalidates the prompt cache. The better arrangement keeps the main agent loop on a single model throughout. When a sub-task suits the cheaper model, spawn a subagent, a separate agent that handles just that piece of work, and run it on the cheaper model. The main loop never changes model, so the delegation avoids that invalidation. If you build on Managed Agents, you set up such a subagent as a `multiagent` roster entry.